# Worked example: adjusting effort through a Claude Code session

A developer opens Claude Code v2.1.316 in the terminal on Opus 5.6, connected to the Anthropic API, with no effort level configured. Effort is the setting that trades token spend against capability.

**Step 1: the feature.** The task is a clearly scoped new feature. Opus 5.6 defaults to `medium`, which suits day-to-day engineering on Opus and Sonnet models with that default, so she changes nothing. On a model with a higher default, `medium` would be the pick for cost-sensitive work that can trade away some intelligence.

**Step 2: one difficult turn.** She types `ultrathink` in her next prompt and the word turns rainbow-colored, which shows that it can raise this turn to `xhigh`. The terminal has supported this since v2.1.311. VS Code's chat box, which also colors the word, and local sessions in the desktop app's Code tab need v2.1.316 or later.

**Step 3: small renames.** What remains is a series of quick edits that she reviews one by one, which is what `low` is for, along with brainstorming and first sketches. She runs `/model`, selects Sonnet 5.6 and presses the left arrow key until the effort slider reads `low`.

**Step 4: timing.** The new level begins with her next message at the latest. Before that, Claude can keep working at the old level, even on the new model. If `CLAUDE_CODE_EFFORT_LEVEL` were set, it would outrank her pick and Claude would use the variable's level.

**Comparing results.** She avoids treating `low` on Sonnet 5.6 as equal to `low` on Opus 5.6. The scale is calibrated per model, so one level name does not mean one underlying value across models.